**Custom video sessions in React Native: the Zoom plugin's Video SDK skill**

The anthropics/knowledge-work-plugins repository on GitHub includes a partner-built Zoom plugin, a Claude plugin for planning, building and debugging Zoom integrations. One of its skills, `zoom-video-sdk-react-native`, addresses React Native apps that need a fully custom video session experience on mobile and build it on Zoom Video SDK. The skill names four ingredients of such an app: the `@zoom/react-native-videosdk` package, event listeners, helper-based APIs, and token flows in which a backend issues a JWT (JSON Web Token).

A basic distinction comes first among the skill's core notes. A Video SDK session, the skill states, is not a Zoom Meeting, and sessions use session tokens. A developer reading the skill should therefore treat "session" and "meeting" as separate things, and should expect the join step of a Video SDK app to be tokenized. The skill's Session Join Pattern example covers that tokenized join flow.

The skill summarizes the SDK's architecture as a "provider + helper model" and devotes a concept page, SDK Architecture Pattern, to it. It characterizes the React Native wrapper as helper-heavy. The helper areas that it lists are audio, video, chat, share, recording and transcription, and the list closes with "etc.", so these six are examples and not the full set. This matches the mention of helper-based APIs in the skill's own description.

For a first reading, the skill's documentation index recommends starting with SKILL.md, then the Lifecycle Workflow, the SDK Architecture Pattern and the Setup Guide.